To get the ID of a brand-new Claude Platform workspace straight into a Python setup script, create the workspace in code and read the ID from the result. Export an Admin API key as `ANTHROPIC_API_KEY`, since a key scoped to a single workspace can't make Admin API calls, and build the Anthropic SDK client with no arguments:

```python
import anthropic

client = anthropic.Anthropic()
workspace = client.organization.workspaces.create(name="Production")
print(workspace.id, workspace.name)
```

That single call to `client.organization.workspaces.create` returns an object carrying both `workspace.id` and `workspace.name`.